**Q: My Claude agent's conversation keeps growing until it hits the context limit. I searched the Claude Cookbook for "compaction" and found two recipes devoted to it. How do they differ?**

Compaction means compressing conversation history so that a long run can continue, and the two recipes at platform.claude.com/cookbook have different emphases.

- "Automatic context compaction" (Pedram Navid, November 2025) manages context limits in long-running agentic workflows by compressing the conversation history automatically.
- "Session memory compaction" (Joe Shamon, January 2026) manages long-running Claude conversations with instant compaction, which it achieves using background threading and prompt caching.

Start with the November 2025 recipe if your goal is keeping an agentic workflow within its context limits. Choose the January 2026 one if you want the compaction step to be instant.